**Q: Our legacy system won't run on this machine. I take it we can't get PROVEN from modernize-verify?**

That's correct. The Code Modernization plugin's `/code-modernization:modernize-verify` command gives each module a verdict of PROVEN, PARTLY PROVEN or NOT PROVEN. If the legacy system cannot run in the environment, Claude is told to say so plainly: the proof is then trace-based and the verdict cannot be PROVEN.

The limitation is also recorded in `test-runs.json`, the file describing what the verification ran. Its `legacy` entry has the fields `ran`, `how` and `why`. In this situation `legacy.ran` is `false`, and `why` gives the reason.